**Needs certificate** is a badge that the Claude Console displays beside the name of an MCP tunnel, the Claude Platform research preview feature that connects Claude to a private MCP server. Adding a certificate authority (CA) certificate clears it. On the tunnel detail page, the developer clicks **Add certificate** and either uploads the file or pastes its contents. In the quickstart, that file is `data/ca.crt`, generated with OpenSSL.